**I thought effort and thinking couldn't be adjusted once a Cowork session was underway. Still true for local projects?**

Not since Claude Desktop v1.11187.4. That release, dated 2026-06-05, added in-session effort and thinking controls for local Cowork projects, so you can adjust those settings from inside the session. The change was described for local projects specifically. The same version brought a second Cowork addition: a low-disk-space warning, shown before Cowork downloads the files it needs to run. If your disk is short on space, the warning appears ahead of that download.